# Configuration review: a draft `orgPluginSettings` list

An administrator of Claude Desktop on 3P submitted this draft of `orgPluginSettings`, the key that locks tool permissions on plugin-provided MCP servers. The plugin declares its server as `DocsSearch`, and Claude Code runs that server. The organization also lists `BuildBot` in `managedMcpServers`.

```json
{
  "orgPluginSettings": [
    {
      "serverName": "docssearch",
      "tools": [
        { "toolName": "query", "permission": "allow" }
      ]
    },
    {
      "serverName": "BuildBot",
      "tools": [
        { "toolName": "deploy", "permission": "deny" }
      ]
    }
  ]
}
```

**Comment 1, letter case.** `serverName` has to be written as the plugin declares it, with the same capitals, so `docssearch` should read `DocsSearch`. Confirm too that `query` is the tool name the server reports, since `toolName` follows that.

**Comment 2, invalid value.** `permission` is required and accepts only `allow`, `ask` or `blocked`. `deny` is not one of them.

**Comment 3, wrong place.** A `managedMcpServers` entry for the same server (same URL, or otherwise the same name) causes the `BuildBot` entry here to be ignored. The `deploy` lock belongs in that entry's `toolPolicy`. The draft entry would take effect only on an operating system where the managed entry is a local (`stdio`) one without a `command`.

**Comment 4, what `allow` does.** Because Claude Code runs `DocsSearch`, this `allow` drops the prompt only in Manual mode in the Claude tab. It applies to that name across every plugin from `allowedPluginMarketplaces`, at whatever address `allowedPluginMcpServers` admits, and it loses to a wildcard `ask` or `blocked`. People working in Code will still see the prompt, as will those whose device's own Claude Code settings replace the plugin server lists.